A home-automation agent gathers its tool definitions from plugins before each call, in whatever order the plugins respond. The available tools seem the same from turn to turn, yet prompt cache reads keep falling to zero.

Cache diagnostics on the Claude API can confirm the suspicion. When each request passes the previous response's `id` in `diagnostics.previous_message_id`, a difference in the `tools` array comes back as a `cache_miss_reason` of type `tools_changed`. The type covers tools that were added, removed or reordered between turns. It also covers a tool's `input_schema` (the JSON describing its inputs) being serialized non-deterministically.

Prompt caching needs a byte-for-byte identical prefix, so equivalent definitions in a different order count as a change. The agent should send the same tool list on every turn, in a fixed order, and serialize the schemas deterministically, for example by sorting their keys.